Before a training session, an agency operations lead named Femi is writing a one-page cheat sheet for new hires who will manage Bing ad accounts with Claude. He needs the exact names of everything inside the add-on his team uses.

That add-on is Microsoft Ads Skills by PaidSync.ai, a Claude marketplace plugin for Microsoft Advertising (Bing Ads). It includes six skills:

- `microsoft-ads-audit` audits an account end to end.
- `microsoft-campaign-build` plans a Search campaign from a short brief.
- `microsoft-google-import-check` plans and checks a Google Ads import.
- `microsoft-results-recap` writes a plain-words recap of a week or month.
- `microsoft-search-terms-waste` finds wasted spend.
- `microsoft-uet-conversion-check` checks conversion tracking.

All six names begin with `microsoft-`, and Femi can copy them onto the sheet exactly as written.